Before rolling out usage monitoring to a design studio's laptops, Tomas set up a test receiver with a certificate he generated himself. He assumed that trusting it on one central server would be enough, and he wants to know whether the laptops need anything.

They do. In Claude Desktop on third-party (3P), the telemetry export sends session activity to the OpenTelemetry collector named in `otlpEndpoint`, and every device makes its own connection to that collector. When the address begins with `https://`, as in `https://otel-collector.example.com:4318`, the collector must therefore present a TLS certificate that the operating system on each device trusts.

Tomas needs to give the collector a certificate that the laptops' operating system trusts. If a TLS-intercepting proxy sits between the laptops and the collector, he has to take that into account too.